**Some of our PDFs sit on disk, some are hosted on the web, and some we've already uploaded to Anthropic. Can the citations feature take all three kinds?**

It can. The Claude API accepts a PDF for citations in three forms, each set in the `source` of a `document` block:

- Base64-encoded data: `{"type": "base64", "media_type": "application/pdf", "data": pdf_base64}`
- A URL: `{"type": "url", "url": "https://.../file.pdf"}`
- A Files API reference: `{"type": "file", "file_id": file_id}`, where `file_id` is the `id` returned by the upload

Whichever form you pick, enable citations on the block (`"citations": {"enabled": True}` in Python). The API extracts the PDF's text and chunks it into sentences. A scanned PDF without extractable text can't be cited in any of the three forms.